**Beginner question: these workflow events have three different IDs and I keep mixing them up. Which is which?**

The prefixes help. Here is a sample phase event from a Claude Managed Agents (beta) workflow run:

```json
{
  "type": "workflow_run.phase_started",
  "id": "sevt_01def...",
  "workflow_run_id": "wrun_01J8XkN5uT3vHpLqRfWdY2",
  "workflow_run_phase_id": "wrph_01Kd3a1f3",
  "processed_at": "2026-10-09T14:01:46Z"
}
```

In this example run, `id` starts with `sevt_` and identifies the event itself. The `workflow_run_id` value starts with `wrun_` and identifies the run, so it repeats across that run's events. A phase ID starts with `wrph_`. Each event of the example also has a `processed_at` timestamp, such as `"2026-10-09T14:01:45Z"` on its `workflow_run.created` event.